**Before reclaiming disk space**

Carla, an IT support technician, is helping a colleague whose laptop is nearly full, and she wants a quick cleanup that doesn't cost him Claude's output.

**Free up space** in Claude Desktop's Settings deletes Cowork project threads too. Threads exist when the organization deploys Claude Desktop with its own model provider and has turned on the project coordinator. In most cases, **Free up space** first keeps a thread's files with the project, and it leaves a thread alone if its files can't be kept just then. It doesn't say whether some files were left out.

The larger risk comes while the project coordinator is off or can't run, for example because the organization has turned projects off. Then the files are deleted with the thread. Carla has her colleague copy the files he needs first, and runs the cleanup afterward.